When a search phrase runs too long, should a ski-resort comparison agent's tool shorten it or send back a refusal? The developer suspects the choice could tilt his test of Claude Fable 5.2 against Claude Opus 5.5.

Anthropic checked this on DeepResearch Bench II, a research-agent benchmark, with a search tool limited to 120 characters. On November 3, 2026, pre-release Claude Fable 5.2 at `high` effort trailed Claude Opus 5.5 at `medium` by 1.9 points on 44 tasks. Follow-up runs on November 6 and 7, three per model in each of two sets, covered 43 tasks. Fable 5.2 trailed by 0.9 points when long queries were cut and by 1.9 (95% interval 0.0 to 3.7) when they were refused. The 1.0-point difference was not a measurable change.

These results favor neither design, so he can pick one and apply it to both models.